Preflight checks for a Zoom Virtual Agent web integration are addressed in the web reference map of the virtual-agent skill, part of the partner-built Zoom plugin for Claude in Anthropic's knowledge-work-plugins repository. The map names three items to keep in those checks. The first is the script host, the second is the CSP (Content Security Policy), and the third is environment alignment, for which it gives the environment identifiers `us01` and `eu01`.